A history lecturer notices that in the same week some students say the material moves too fast and others say it drags. She wonders whether anyone sees AI as a way past that problem rather than just a writing aid.

Jeff Rubin, Chief Digital Officer at Syracuse University, does. Asked in a Q&A with Anthropic about the biggest thing he is trying to do with Claude, he answered: "Fundamentally change pedagogy," meaning the methods of teaching. In his view, how teachers teach and students learn hasn't changed in over a hundred years: a lecture, note-taking, then projects, reports and exams. Rubin, who teaches a class of a couple hundred students, said the difficulty of reaching every student where they are exists whether there are 200 students or 15. He said the current model can't be individualized, but that AI is going to allow it.